**Q: In Anthropic's calendar agent tutorial, does the tool that lists events take a start and end range? I'm trying to remember the schema.**

There is no range. `list_calendar_events` accepts a single required parameter, `date`, a `string` with format `date`. The Python definition for the Claude API is:

```python
{
    "name": "list_calendar_events",
    "description": "List all calendar events on a given date.",
    "input_schema": {
        "type": "object",
        "properties": {
            "date": {"type": "string", "format": "date"},
        },
        "required": ["date"],
    },
}
```

`input_schema` is the JSON Schema for the arguments that Claude passes. This definition sits next to `create_calendar_event` in the same `tools` array, which lets Claude check what is already scheduled before it creates something new. The tutorial's example asks `claude-opus-5-6` to check Monday, March 30, 2026 and then book a one-hour planning session that avoids conflicts.